The Terraform Registry docs for the `anthropics/anthropic` provider list the arguments and attributes of every Claude Tag resource. Consult them for any setting that the Claude Tag API represents as an object, `guest_policy` for example, because such settings take a different form in Terraform. The docs are at https://registry.terraform.io/providers/anthropics/anthropic/latest/docs. The Claude Tag API is in beta and available only to Claude Enterprise organizations.